When developers' machines are spread across arbitrary addresses, Claude Code can still accept their organization's Claude apps gateway as long as the gateway's hostname resolves exclusively to private ranges. RFC 1918 space qualifies, and so does CGNAT `100.64.0.0/10`. Operators arrange this by placing the gateway behind a VPN or an internal load balancer, which gives it a private address.